ZDR (zero data retention, referring here to Legacy ZDR) on the first-party Claude API is requested by contacting the Anthropic sales team at `https://claude.com/contact-sales`. The arrangement keeps prompts and responses from being stored at rest after the API response is returned, except where needed to comply with law or combat misuse. The route can differ on other platforms. On Claude Platform on AWS, for instance, your Anthropic account representative enables it.